**Hardest question comes at the end of the session. Anything to plan for?**

*My tutoring app starts with easy warm-ups and saves the tough problem for the final turn. I assume adaptive thinking treats a late turn the same as an early one?*

Don't count on that. With adaptive thinking, Claude decides for each request whether and how long to think, and the thinking per request tends to drop as a conversation grows longer. Your tough problem arrives at the point where less thinking is expected.

Steer that turn from the prompt by ending the user message with this line:

```text
Please think hard before responding.
```

It affects that one turn, and the cached prompt stays as it is. To confirm the effect, compare `usage.output_tokens_details.thinking_tokens` on those late turns with and without the line.